On his first week at a logistics company, Tomás inherits a skill that a former colleague built with the Claude API. Nobody left notes on how many times it was revised, and he wants to see which revisions exist before he changes anything.

List Skill Versions is the Claude API endpoint for this question. It lists the versions of the skill identified by `skill_id`:

```
GET /v1/skills/{skill_id}/versions
```

Tomás puts the skill's identifier in place of `{skill_id}` and uses the GET method. The identifier is the only path parameter, since he is asking about the skill's versions as a group. This path is shared with Create Skill Version, which uses POST. A request about one particular version goes to a longer path, `/v1/skills/{skill_id}/versions/{version}`.